**Q: Our help desk replied to my ticket asking for a "diagnostic report" from Claude Desktop. I use it with Claude for Government and have never made one. Where is that?**

It's in the app's **Help** menu, under **Troubleshooting**. A help desk may ask for this report when something in Claude Desktop isn't working.

Make the report from that menu and export it to a file. Before you attach the file to your ticket, review it so that you know what you are sharing. The order is create, export, review, and then attach. Your IT help desk is also the right contact for other questions about the Claude Desktop app.